**Q: One `inline_agents` switch covers the whole `multiagent` block in Claude Managed Agents, correct? And a list under `subagents` satisfies both sides?**

Neither is right. Inline agents (unsaved agents defined when work is handed out) have two switches, `subagents.inline_agents` and `workflows.inline_agents`. Both start on, and `{"type": "disabled"}` turns either one off.

Whichever setting you disable needs at least one entry in its own `predefined_agents` list. Those lists are empty by default, so disabling inline agents under `workflows` while listing agents only under `subagents` fails with a 400 error. For updates, the server evaluates the settings as they stand after the update, so the resulting state is what must be valid.

This applies to the `multiagent_20261001` type in the Managed Agents beta (`managed-agents-2026-04-01`), a type that Amazon Bedrock doesn't support.